Marta leads developer tooling at a logistics company. Every new hire gets a wiki page asking them to paste a checking script and a custom terminal footer into their Claude Code settings, and half of them never do it.

Her company already manages Claude Code in the terminal from the Enterprise Admin Console, so she can deliver both centrally. The JSON on the console's **Claude Code** page can set `hooks`, which run commands at points such as before a tool call, and `statusLine`, which sets the status line. Both settings run commands on the developer's computer. Claude Code applies them as managed settings and doesn't ask the developer first, so nobody has to paste or approve anything. The two settings need Claude Code 2.1.336 or later, and the console doesn't install the programs that they run.